Last week Aisha, an events coordinator, had Claude pull venue quotes from her work Outlook. Reopening that chat today, she still sees the retrieved messages, although a coworker told her that Claude fetches things only on demand.

Both observations are true of the Microsoft 365 connector for Claude on work or school accounts. Documents and other content are retrieved only during active queries. Each request creates a fresh data flow that is cleaned up after the response is returned. Tool call results, meaning the data the connector returned, are retained when they are part of a stored chat, and that is what Aisha is looking at.

The cleanup also doesn't remove a copy of a file that Claude has saved. For some files and email attachments, Claude can save the original outside Microsoft 365. That ability is rolling out gradually and isn't available to every organization.